# Spot the omissions: a `navigate` result

Developers who handle calls from Claude's browser use tool (`browser_toolset_20260801`) in their own code must build each `tool_result` themselves. Compare the draft below with the call that it answers.

Claude's call:

```json
{
  "type": "tool_use",
  "id": "toolu_01NRLabsLyVHZPKxbKvkfSMn",
  "name": "navigate",
  "toolset_name": "browser",
  "input": { "url": "https://example.com/docs" }
}
```

The draft result:

```json
{
  "type": "tool_result",
  "tool_use_id": "toolu_01NRLabsLyVHZPKxbKvkfSMn",
  "content": [
    { "type": "text", "text": "Navigated to https://example.com/docs" }
  ]
}
```

**First omission: `toolset_name`.** Claude marks each member call with `"toolset_name": "browser"` and puts the specific member, here `navigate`, in `name`. The application echoes `toolset_name` on the matching result.

**Second omission: the tab report.** A `navigate` call receives its address in `url`, and its result reports the tab that it loaded in a `browser_state` block. The `content` array can hold more than one block type, so this block follows the text.

The completed result:

```json
{
  "type": "tool_result",
  "tool_use_id": "toolu_01NRLabsLyVHZPKxbKvkfSMn",
  "toolset_name": "browser",
  "content": [
    { "type": "text", "text": "Navigated to https://example.com/docs" },
    {
      "type": "browser_state",
      "tabs": [
        {
          "tab_id": "tab-1",
          "title": "Documentation",
          "url": "https://example.com/docs",
          "active": true
        }
      ]
    }
  ]
}
```

A `read_page` result, by contrast, is returned as text. Teams that prefer not to handle calls by hand can start from the browser toolset class in the Python and TypeScript SDKs, which is in beta, or from a partner's integration.